**Claude Code team and usage data activity types**

`claude_code_team_memory_updated` is the Compliance API activity type for an update to Claude Code team memory shared with the organization. `claude_code_team_memory_acl_updated` records an RBAC (role-based access control) group being added to or removed from the team-memory ACL, its access control list. `claude_code_team_onboarding_guide_updated` covers a team onboarding guide being created, updated or deleted. `claude_code_usage_data_deleted` means all of the organization's Claude Code usage data was deleted from its usage analytics. Each is an `activity_types[]` value on `GET /v1/compliance/activities`.